A small brewery wants a script that produces label text for each new batch. The developer has the API key ready and needs the basic shape of a single request to Claude from TypeScript, with the compiler checking what goes out and what comes back.

The call in the Anthropic TypeScript SDK is `client.messages.create()`. It is awaited, and it takes one object holding `max_tokens`, `messages` and `model`. The SDK supplies a type for each side: `Anthropic.MessageCreateParams` for the parameters and `Anthropic.Message` for the result.

```typescript
const client = new Anthropic();

const params: Anthropic.MessageCreateParams = {
  max_tokens: 1024,
  messages: [{ role: "user", content: "Write label text for a smoked porter." }],
  model: "claude-opus-5-6"
};
const message: Anthropic.Message = await client.messages.create(params);
```

Each entry in `messages` has a `role` and a `content`. The object can also be written inline in the call when no separate `params` variable is needed.